### Is the name I chose the environment's identifier?

*I called my Claude Managed Agents environment "my-dev-env" when creating it from Go. Is that string its ID, or is there a different value I should log?*

The name and the identifier are different values. The object returned by `client.Beta.Environments.New` carries `environment.ID`, which begins with the prefix `env_`. The call takes a context as its first argument and returns an error alongside the environment, so check the error before reading the ID:

```go
ctx := context.Background()

environment, err := client.Beta.Environments.New(ctx, params)
if err != nil {
    panic(err)
}
fmt.Println(environment.ID) // env_...
```

In this snippet, `params` is your `anthropic.BetaEnvironmentNewParams` value, which holds `Name: "my-dev-env"` and the `Config`. Log `environment.ID` when you want the value that identifies the environment.